# Walkthrough: one renewal, two installs, two different log results

An operator runs a Claude Enterprise MCP tunnel with his own certificates on a Helm install and a Docker Compose install. His new `tls.crt` and `tls.key` have passed their check.

The Helm install has the default name, so its commands use `values.yaml` and `mcp-tunnel`. An install with another name would use that name instead, and one managed with Argo CD or `kubectl apply` (including Kustomize) would follow these Helm instructions wherever its tool has none. He updates the `tunnel-tls` Secret, which `serverCertSecret` names, from the directory holding the new files:

```bash
kubectl -n mcp-tunnel create secret generic tunnel-tls \
  --from-file=tls.crt --from-file=tls.key --dry-run=client -o yaml |
  kubectl -n mcp-tunnel patch secret tunnel-tls --patch-file /dev/stdin
```

Pods in `Init` would be deleted so that they restart, with no log check. His aren't, and the `mcp-proxy` log shows `TLS certificate reloaded`.

On the Docker Compose host, he runs this, with his own directory in place of `/path/to`:

```bash
sudo cp /path/to/tls.key data/tls.key && sudo cp /path/to/tls.crt data/tls.crt
```

Two minutes later, that log has no reload line. He considers three cases:

1. `reload cert failed` with no reload after it would mean that the proxy still serves the old certificate and the files need correcting. The log shows no failure.
2. No failure after `mv` or `install` would call for creating both containers again, because the proxy doesn't see files replaced that way. He used `cp`.
3. No failure otherwise means that the proxy didn't see the files, so he checks where he wrote them.

He had run `cp` outside this install's deployment directory. Repeating it in the right place produces the reload line.